Marcus keeps his project's conventions in a `CLAUDE.md` file, including a rule that database calls go through one helper module. He wants to script a bug check with nobody at the keyboard. Assuming the script would ignore those conventions, he has started copying the rules into the prompt.

The copying is unnecessary. The review started by Claude Code's `/code-review` command follows the project's `CLAUDE.md`. That is true in an interactive session and also in a non-interactive `-p` run.

Code that breaks a `CLAUDE.md` rule falls under the Nit severity, a minor issue worth fixing. Reviews can hide nits by default, depending on the model, effort level and version, so Marcus adds `--include-nits` (Claude Code v2.1.339 or later) to see them.